The Claude Code GitHub Action, IDE extensions, and the Claude desktop app all start runs that count as Claude Code usage. Monthly API credits on Max, Ultra, and Team plans therefore don't cover those runs. Adding the `-p` flag makes no difference: a `claude -p` run launched by one of these three is still classed as Claude Code usage and stays outside the credits.